**Create RBAC Group (Claude API, beta)**

Create RBAC Group is the beta Claude API endpoint that makes a new RBAC Group in the Claude Enterprise tenant. It is a POST request to the collection path:

```
POST /v1/organizations/rbac_groups
```

A group's source type records where it came from. Any group made through this endpoint gets source type `"direct"`, whereas groups provisioned by an identity provider carry source type `"scim"`.